**Q: I came across Anthropic's claude-desktop-buddy repo on GitHub. Is this a product they're actively developing, or more of a sample?**

It is a sample. The CONTRIBUTING.md of anthropics/claude-desktop-buddy calls the repository a reference implementation, meaning a worked example of one device that speaks the BLE (Bluetooth Low Energy) protocol described in the repository's REFERENCE.md. The same file states that it is not an actively maintained project.

The example device is a desk pet built on ESP32. Claude for macOS and Windows can connect Claude Cowork and Claude Code to maker devices over BLE, and the pet shows one way to use that connection: it wakes when sessions start and lets you approve or deny permission prompts from the device.